**Test vectors for leaf canonicalization**

Test vectors let a developer check code that hashes leaves (event entries) of the Access Transparency transparency log (beta, Claude Compliance API). The canonical JSON is:

```json
{"accessed_at":"2025-07-08T18:39:58Z","accessor_department":"Trust & Safety","actor":{"email_address":null,"type":"anthropic_actor"},"created_at":"2025-07-08T18:40:00Z","id":"activity_01GPXmAhizavrUuoXNn3tzeA","organization_id":"org_015gtSHLz269eTwgrH8NX5yk","organization_uuid":"25f6429a-3293-49bf-afed-cb312911554b","reason_code":"safety_review","resource_details":{"id":"msg_01HXAMPLE12345678","parent":null,"type":"message"},"type":"anthropic_access","workspace_id":"wrkspc_01PaGUP2rbg1XDh7Z9W1CEpd"}
```

Its base64 leaf hash is `6ro7vTcFq+sYDZiiGvZaFetUIoMSLig3DGDrCKK1HFU=` with version byte `0x01` and `1iKC1LbEakcNTfp8OwW4LtItQu4+/K/pzaDDLVIA5XE=` with `0x02`. Placing `"user_profile_id":"uprof_01H7Z9W1CEpdPaGUP2rbg1XD"` between `type` and `workspace_id` makes a 12-key `0x02` entry that hashes to `onAlpkDfdXmHPvbffiTpHAgBacf/mJCzTfNDibDrYp4=`.